# Five beliefs about Claude API tool properties, checked

**"Leaving `"direct"` out of `allowed_callers` has no effect."** False. The `allowed_callers` array in a Claude API tool definition restricts who may call the tool. A value such as `"allowed_callers": ["code_execution_20260120"]`, which lacks `"direct"`, guides Claude to reach the tool only from code running in the code execution sandbox.

**"The caller string must match the code execution version in my request."** False. The API accepts `"code_execution_20260120"` and `"code_execution_20260521"` as caller values and treats them as interchangeable. Whichever of those two tool versions a request declares, it satisfies a tool that lists either string.

**"Loading a tool halfway through a conversation breaks the prompt cache."** Not for deferred tools. A tool marked `defer_loading: true` stays out of the initial system prompt, and tool search can bring it in later while an existing cache entry remains valid. The `cache_control` breakpoints go on tools that aren't deferred.

**"`eager_input_streaming` works on any tool."** False. The property belongs to user-defined tools alone. On such a tool, `true` enables fine-grained streaming of the tool's input and `false` retains standard buffered streaming. Anthropic-provided tools, whether server or client, don't take it.

**"The wait tool is a client tool, so it takes what the Bash tool takes."** False. The wait tool (`wait_20261101`, part of async tools) is the most restricted entry in a `tools` array. Among the six optional properties it allows `cache_control` and nothing more. Adding `strict`, `defer_loading`, `allowed_callers`, `input_examples` or `eager_input_streaming` to it produces a 400 error.